# Worked example: how long objects last in an EFS customer-owned bucket

Suppose an organization in the Enterprise Frontier Safeguards (EFS) beta on Claude Platform has created its customer-owned Amazon S3 bucket with the setup file from the Claude Console. That file turns versioning on, so objects can have earlier versions, and leaves S3 Object Lock off. It also blocks public access, turns ACLs off (`BucketOwnerEnforced`), and sets default encryption to the KMS key, named by key ARN, with S3 Bucket Key on. Lifecycle rules then act on the objects below.

| Object | What the rule does |
| --- | --- |
| A Transcript | It expires after 28 days, and its earlier version is deleted 3 days later. |
| A Safety Case summary | It follows the same 28-day and 3-day schedule. |
| Your team's response to a Safety Case | It expires after 2,555 days, about 7 years. |
| An old version under `slab/` or `media/` | It is deleted after 3 days. |
| An unfinished multipart upload | It is stopped after 7 days. |
| An inventory report | It expires after 14 days. |

The response row stands for all Safety Case files other than summaries. If one of those files is replaced by a newer version, the earlier version stays for 2,555 days counted from when it stopped being current. Leftover delete markers are removed by their own rule.

To find the inventory reports before they expire, look in the same bucket. Daily reports on `slab/` and `media/` arrive under `inventory/`. Two further reports, covering the same prefixes beneath `safeguards-data/`, arrive under `safeguards-data/inventory/`.